Between the end of a Zoom meeting and the first download, two things happen: the cloud recording is processed, and the `recording.completed` webhook fires. After that an app makes its API calls, one step to download the recording files and a final step to get the transcript, provided transcripts are enabled. Counting the meeting's end as step one, this is a five-step sequence, which the Recording & Transcription guide in the Zoom plugin for Claude labels the Recording Flow.